Five tools are listed for the Claude marketplace plugin that serves PopHIVE's datasets from Yale School of Public Health. They are `search_health_data`, `get_available_datasets`, `time_series_analysis`, `compare_states` and `filter_data`. A user who sees those tool names in the marketplace is looking at the plugin called PopHIVE Public Health Data, which covers near real-time public health data.